The tax look-back read in the `estate-and-tax-brief` skill, from Anthropic's Claude for Financial Advisors plugin, is time-bounded. When Claude dispatches the read to its extractor, a `claude-for-financial-advisors:source-extract` subagent, it passes the time window along with the schema. The window is the household's most recent filed tax year, and the year-specific tax constants use that same year. If the advisor has named a year, Claude hands over that year instead.